A support engineer named Lerato has a ticket: a customer's Model Context Protocol (MCP) server gets plain completions from the client's model without trouble, but receives an error as soon as it attaches tool definitions to the request.

This is the behavior set by SEP-1577, the MCP proposal created on 2025-09-30. It fences tool use in sampling behind a new client capability, `sampling { tools {} }`. The `sampling/createMessage` method MUST throw an error when tools or `toolChoice` are defined but `clientCapabilities.sampling.tools` is missing.

Lerato should check whether the client's capabilities include this:

```json
{ "sampling": { "tools": {} } }
```

If it is absent, the server should leave `tools` and `toolChoice` out of its requests to that client. Later protocol changes appear in the current MCP specification and its changelog, not in SEP-1577.